**My Claude prompt search picks the best variant each round using the test split. Can I report the final test score as my held-out result?**

No. What a split is depends on how you use it, and the label does not change that. If its score chooses the winner each round, it is a selection set, even when your setup calls it "test". Winners were picked because they did well on that data, so the score overstates how they perform elsewhere. This applies whether you are searching over prompts, Claude models or effort levels. For the headline number, pre-register confirm runs, meaning you commit to them in advance, and report what they show. Expect train-to-holdout shrinkage: the confirmed gain will probably be smaller than the one you saw during selection.